A smart-greenhouse controller asks Claude to explain sensor alerts. After the `anthropic` Python package goes to version 2.0.0, the program dies with a `TypeError` in two places: where it constructs the outgoing message, and where it declares a message class with an extra sensor field.

Both follow from one change. `anthropic.types.MessageParam` was a single `TypedDict` in v1 and is a union of three role types in v2. Calling it raises a `TypeError`, and a type checker flags the call, so the message becomes a dict:

```python
# Before
message = MessageParam(role="user", content="Hello")

# After
message: MessageParam = {"role": "user", "content": "Hello"}
```

Subclassing raises a `TypeError` too, so the custom class should inherit from the type for its role, such as `UserMessageParam`. `BetaMessageParam` has the same limits on calling and subclassing.